# Review comments on a draft Claude for Outlook runbook

An IT team drafted an internal runbook for the Claude for Outlook add-in. These are the reviewer's comments on four of its lines.

**Draft: "Someone in IT approves Microsoft Graph access."**
Name the role and give the link. A Global Administrator or a Cloud Application Administrator opens it in a browser signed in to the Microsoft 365 tenant, then selects Accept:

```
https://login.microsoftonline.com/organizations/v2.0/adminconsent?client_id=c2995f31-11e7-4882-b7a7-ef9def0a0266&scope=https://graph.microsoft.com/Mail.ReadWrite%20https://graph.microsoft.com/Calendars.Read%20https://graph.microsoft.com/User.Read%20offline_access&redirect_uri=https://pivot.claude.ai/auth/callback
```

**Draft: "After consent, a token is passed to `pivot.claude.ai`."**
This is wrong. The redirect to `pivot.claude.ai` holds only the consent outcome. Neither a token nor an authorization code is ever in it.

**Draft: "If 'Couldn't connect to Microsoft Graph' stays, keep retrying."**
When Retry has not cleared the message, the user should ask the Microsoft 365 administrator whether Microsoft Graph consent is complete. The user also sends the text from "Copy error for support" or the link from "Copy link for your admin", according to which button is on the screen.

**Draft: "Any desktop Outlook will do."**
Remove this line. Outlook 2016 and 2019 perpetual or volume-licensed editions can use an older browser engine for add-ins, and the Claude pane may stay blank in them. Direct those users to a current Microsoft 365 subscription version of Outlook or to Outlook on the web.